Priya builds software for a museum's archive and likes to compose every call to Claude in her own code. She wants to decide which catalogue scans go into each request, and she has already written the code that repeats calls while her agent uses tools.

The Messages API matches how she works. With it, the developer writes each request and any agent loop personally. It is one of two ways to build with Claude; the other, Claude Managed Agents (in beta), runs the loop and tools for the developer.

When her requests grow toward the limit of Claude's context window, the Claude Academy course on giving Claude the right context suits her setup, because its lessons use the Messages API. The course code is Python, and reading it is enough.